When the material to be cited is ordinary prose, such as an article made of full sentences, and the application wants locations expressed as character positions counted from 0, the fitting Claude API document type is plain text. With citations enabled on it, the content is broken into sentence-sized chunks automatically, and each citation reports character indices rather than page numbers or block indices.